A developer inherits an old script that drafts real-estate listings. It glues one long prompt string together from speaker markers and sends it to Claude. He wants to know whether it will survive a move to version 1.x of the `anthropic` Python SDK.

It will need rewriting if it uses the Text Completions API, which is removed in SDK 1.x. Four names identify such code: the call `completions.create`, the constants `HUMAN_PROMPT` and `AI_PROMPT`, and the parameter `max_tokens_to_sample`.

```bash
rg -n -F -e completions.create -e HUMAN_PROMPT -e AI_PROMPT -e max_tokens_to_sample .
```

Before editing, he sorts the hits. Anthropic SDK call sites are edited, and so are tests, README snippets and notebooks within the upgrade's scope. A matching name that has nothing to do with the Anthropic SDK is left alone, as are installed packages and vendored third-party code.